The managing editor of a trade publisher has AI producing many kinds of output, from routine tags to drafts that carry real consequences if wrong. Her staff can't read everything, and she needs a way to decide where people should look.

The guide "Deploying AI from pilot to production", written by Anthropic with Accenture and introduced on September 14, 2026, addresses this with a four-tier oversight model. The tiers are automated, sampled, reviewed and advisory. The model matches human review to the risk of each output, so the kind of checking depends on what a given output puts at stake. For each tier, the guide gives example tasks and a review cadence, meaning how often people check the work. The editor can compare her own outputs with those example tasks to place each one in a tier.